The booking system at a furniture delivery company refuses any record with a field it doesn't recognize, so Hana has been stripping unknown keys out of Claude's tool calls by hand. Her tool takes an order ID and an address, and the address is an object of its own.

Strict tool use in the Claude Messages API replaces the cleanup. It is turned on with `"strict": true` and makes Claude's input match the tool's `input_schema`. In that schema, `"additionalProperties": false` means the input can't carry a field the schema doesn't name. Strict tool use requires the setting on every object, so Hana writes it twice: once on the outer object and once on `address`.

```json
{
  "name": "book_delivery",
  "description": "Books a furniture delivery.",
  "strict": true,
  "input_schema": {
    "type": "object",
    "properties": {
      "order_id": {"type": "string"},
      "address": {
        "type": "object",
        "properties": {"city": {"type": "string"}},
        "required": ["city"],
        "additionalProperties": false
      }
    },
    "required": ["order_id", "address"],
    "additionalProperties": false
  }
}
```